**`AvailableToolsLimitExceededErrorDetails`**

`AvailableToolsLimitExceededErrorDetails` is an object type defined in the Claude Messages API reference, where it appears under the heading "Available Tools Limit Exceeded Error Details". It lists one field, `error_code`, and that field has a single fixed value, the string `"available_tools_limit_exceeded"`. Written as JSON, the object looks like this:

```json
{
  "error_code": "available_tools_limit_exceeded"
}
```